Requests, input tokens, output tokens, cache-aware input tokens and tokens can each be capped per minute for a Claude workspace's models, and tokens can also be capped per day. The matching Rate Limits API limiter types are `requests_per_minute`, `input_tokens_per_minute`, `output_tokens_per_minute`, `input_tokens_per_minute_cache_aware`, `tokens_per_minute`, and `tokens_per_day`. Fast mode adds `fast_itpmca` (input tokens per minute, cache-aware) and `fast_otpm` (output tokens per minute), provided the list endpoints display them for the organization. Set Workspace Rate Limits, which Claude Platform on AWS lacks, accepts these for groups whose `group.type` is `model_group`.